**Switching focus between monorepo packages in Claude Code**

A developer who works on `packages/api/` one day and `packages/web/` the next should change where they launch `claude`. Starting in a package's directory loads that directory's CLAUDE.md instructions and its parent directories' files at launch. Rewriting an exclusion list every time the task changes is the wrong tool for this. Claude Code's list of skipped CLAUDE.md files, `claudeMdExcludes`, is static and is not meant for per-task use.